**Q: I'm new to Claude Code. It stopped and said the context limit was reached. Is my session dead?**

No, you can continue, and the message tells you how. Claude Code shows one of two request errors when it hits its context limit:

- `Context limit reached · /compact or /clear to continue`
- `Context limit reached · /clear to continue`

With the first wording, you can choose between running `/compact` and running `/clear`. The second wording names only `/clear`, so that is the command to use. Check which version is on your screen before typing anything. These errors and commands work the same way in the CLI, the Desktop app and cloud sessions.